A founder planning an agent that migrates legacy shell scripts needs a rough per-job cost for long command-line work. She also wants to know whether jobs can be cut off by a limit on how much the model writes.

Anthropic's Terminal-Bench 3 runs on Claude Managed Agents offer a reference point. At `high` effort, Claude Opus 4.7, Claude Opus 4.8, and Claude Opus 5 each spent $8 to $15 per task. The costs are what a customer would be billed at list prices, re-priced request by request from usage records with the 5-minute prompt-cache lifetime.

Cutoffs did occur: Claude Opus 4.7 ended 11 of its 148 attempts at its output cap. She can use the range as a starting estimate, then compare models on her own scripts by cost per completed task, recording which attempts stop at the cap.